Jun is setting up Claude Tag so that Claude can reach his company's internal documentation service. The same host also serves billing and admin endpoints that have nothing to do with the job, and he does not want to open the entire host just to reach one area of it.

An access bundle in Claude Tag can hold custom connections, each with an allow rule. The Claude Code 2.1.290 release (October 5, 2026) added an optional Path prefixes field to the step where a custom connection is created. With prefixes entered, the allow rule can cover only those paths instead of the whole host.

Jun creates the custom connection in the access bundle and enters the documentation paths in Path prefixes. Because the field is optional, a colleague who does want the rule to cover a whole host does not have to fill it in.